To give Claude access to Stripe in Claude Tag, an admin opens **Organization settings**, chooses **Claude Tag**, and goes to **Claude's connectors**. Clicking **Add** and picking **Stripe** brings up a connect form to complete. The button that saves the Stripe connector is **Connect**. If this is the first Stripe credential added from that tab, saving makes it active across all workspaces and channels, so check where a new connector applies beforehand.